**Two executive statements on the HCLTech partnership, annotated**

On October 21, 2026, Anthropic announced a partnership with HCLTech, which entered the Claude Partner Network as a Global Premier Partner. One executive from each company was quoted.

**C Vijayakumar, CEO and Managing Director at HCLTech**

> "Few technology companies combine the scale of a global systems integrator with the product depth of an ISV."

*Note:* An ISV is an independent software vendor. Vijayakumar claimed that having both qualities gives HCLTech a rare advantage in securely engineering and deploying agentic AI at scale, and he said that partnering with Anthropic further strengthens those capabilities. His argument rests on what kind of company HCLTech is.

**Daniela Amodei, Co-founder and President at Anthropic**

> "AI can only be as useful as it is trustworthy, and we build Claude to give companies the confidence to bring it into their most sensitive and valuable work."

*Note:* Amodei went on to say that HCLTech manages those kinds of systems for banks, hospitals, telecom companies and manufacturers. Her argument rests on the kind of work that Claude was being brought into.

**Context for both statements**

Anthropic wrote that in the industries HCLTech serves, mistakes are expensive, and each change must be reviewed, logged, and approved. The partnership, it said, was built to bring Claude into that work with controls designed for those environments.